Two lists disagree on a screen at a dance-studio scheduling startup. The developer sees a routing prefix for a Claude model on an AWS page that Anthropic's table of Amazon Bedrock prefixes doesn't show, and she wonders whether one of them is a typo.

A mismatch can be expected. AWS adds prefixes (the `global`, `us`, `eu`, `jp` or `au` at the front of an inference profile ID) over a model's life, so Anthropic's table for `bedrock-runtime` can differ from AWS's Anthropic model cards.

Each card gives the model's inference profile IDs and the regions in which each ID works. A card may additionally show regions where the base model ID, such as `anthropic.claude-sonnet-5-5`, works with no prefix, although in most regions that returns HTTP 400. The cards are at https://docs.aws.amazon.com/bedrock/latest/userguide/model-cards-anthropic.html.